**Matching a subject to a tool name in atlasFindings**

Users of eSentire Atlas can find the atlasFindings plugin on the Claude marketplace at claude.com/marketplace/plugins/atlasfindings. It exists for searching, investigating and acting on Atlas data, and it lets them investigate findings, query assets and act on tickets across their eSentire Atlas environment. This guide starts from a subject and points to the tool names that mention it, covering everything apart from tickets.

**If the subject is a finding,** three names apply: `list_findings`, `get_finding` and `update_finding`. Among the tools in this guide, `update_finding` is the only one with update in its name.

**If the subject is signal data,** the matching name is `get_signal_data`.

**If the subject is an asset,** the choices are `list_assets` and `get_asset`. These correspond to the "query assets" part of the plugin's description.

**If the subject is a vulnerability,** look for `list_vulnerabilities` and `get_vulnerability`.

**If the subject is missing patches,** a single tool carries the term, `list_missing_patches`.

**If the subject is an organization,** atlasFindings offers `find_org_list`, `get_organization` and `get_organization_tree`. The first shortens the word to "org", while the other two spell it out.

**If the subject is a child customer,** the relevant name is `verify_child_customer`.

All of these names are written in lowercase with underscores, and each begins with its verb.